"Confirm subscription" is the final button in the process of moving a Claude Pro plan from monthly to annual billing. Once the subscriber clicks it, the subscription's billing period changes from monthly to annual immediately. The switch does not wait for the current month to run out. Whatever time was left on the monthly subscription is credited automatically to the first annual invoice.